**Batch tool**

A batch tool is a tool that the developer defines for Claude and whose job is to invoke multiple other tools simultaneously. The Claude Academy course "Claude with Amazon Bedrock" presents it as a remedy for versions of Claude that tend to make independent tool calls sequentially. Once it is implemented, the chances that Claude makes multiple tool calls in a single message increase greatly. In the course's example the tool carries the name `batch_tool`.